# Code review: daily report of scheduled deployment runs

The change adds a shell job that reports one day of cron-fired runs from Managed Agents (beta) through the Claude API's `GET /v1/deployment_runs` endpoint.

```bash
curl -g "https://api.anthropic.com/v1/deployment_runs?created_at[gte]=2026-11-02T00:00:00Z&created_at[lte]=2026-11-03T00:00:00Z&limit=5000" \
    -H 'anthropic-version: 2026-10-21' \
    -H 'anthropic-beta: managed-agents-2026-04-01' \
    -H "Authorization: Bearer $ANTHROPIC_API_KEY"
```

**Overlapping days.** Both `created_at[gte]` and `created_at[lte]` are inclusive, so a run created exactly at midnight lands in two consecutive reports. Keep the inclusive lower bound and use the exclusive `created_at[lt]` on top. The remaining option, `created_at[gt]`, is the exclusive lower bound.

**Manual runs leak in.** Without `trigger_type`, the endpoint returns all runs, including the `"manual"` ones that come from creating a session directly against a deployment. The report needs `trigger_type=schedule`.

**Page size is out of range.** The ceiling for `limit` is 1000, and the default is 20. One call may also be too few. Repeat the request with `page` set to the previous `next_page` until that field comes back null, and handle the 400 that an expired or invalid cursor causes.

**Report key.** Identify each scheduled slot by the pair of `deployment_id` and `trigger_context.scheduled_at`, since at most one run is recorded per pair. That timestamp is the UTC instant when the cron expression matched in the configured timezone, taken before jitter is applied. It is a different field from `created_at`.

The corrected first request uses this query string:

```text
?created_at[gte]=2026-11-02T00:00:00Z&created_at[lt]=2026-11-03T00:00:00Z&trigger_type=schedule&limit=1000
```